# Design note: sizing, tracing and sustaining workflows in Claude Code

Workflows in Claude Code spawn agents to carry out work. A team that adopts them has to consider scale, traceability, durability and when a multi-agent run is worthwhile.

**Scale is guided, not limited.** Claude Code 2.1.202 (July 6, 2026) added "Dynamic workflow size" to `/config`. Its choices of small, medium and large referred to agent counts and controlled how large Claude generally made dynamic workflows. It was released as an advisory guideline and not as an enforced cap, so a design should not treat it as a guaranteed maximum number of agents.

**Runs can be reassembled from telemetry.** That release also attached two OpenTelemetry (OTel) attributes to the telemetry that workflow-spawned agents emitted:

```text
workflow.run_id
workflow.name
```

With these, the activity of a workflow run could be reconstructed from OTel data.

**Background runs outlive their process.** Version 2.1.196 (June 29, 2026) made workflows and long-running commands in background sessions survive a stop, restart or update of the session's process, Windows included. Background agent workers that a daemon restart had killed were resumed automatically when the agents view next opened.

**Review comes in two weights.** In 2.1.202, `/review <pr>` went back to being a fast single pass. The multi-agent review was reached through `/code-review <level> <pr#>`, which takes an effort level and a pull request number. A team can use the first for speed and the second when it wants multiple agents at a chosen effort.